**Troubleshooting: a Claude API savings estimate looks too good**

*Symptom.* A cost-optimization report for a Claude API workload lists savings ceilings (the most each lever could save) that add up to more than the bill, or one line is implausibly large. Check these causes.

**All uncached input was treated as cacheable.** The measured `uncached_input_tokens` includes payload unique to each request, which prompt caching can never serve. Compare the number with the code that builds requests and keep only the input that is truly shared. If the workload is mostly one-off payload, or caching already works well, the corrected ceiling will be small.

**The caching figure was never bounded.** For agent loops, Anthropic's published range is a several-fold cost reduction when hit rates are high. Use it as a sanity limit, and rework any estimate that exceeds it.

**Batch savings came from a per-model total.** The batch ceiling is 50% of standard-tier spend on traffic nobody is waiting for, which is narrower than half of a model's spend. A profile grouped by model cannot separate that traffic out. Regroup by `service_tier` to see what is batched already, shrink `time_bucket_width` until scheduled spikes show, and ask the owner what can be delayed.

**Two levers counted the same tokens.** Caching an inlined document and deleting it cannot both deliver their savings. Size every ceiling on its own, sort them, then walk down the list and subtract from each whatever overlaps with a higher-ranked lever.

*Check after fixing.* The deflated ceilings should total no more than the bill. If they still exceed it, an overlap remains somewhere in the list.